STARTTLS is required of any SMTP server that you connect to self-hosted Claude Managed Agents for alert email. The SMTP server must offer it with a certificate that your Managed Agents server trusts, and a certificate from your own certificate authority qualifies once you've set up that trust. Your server also has to reach the SMTP server directly. The port is 587 unless you configure another with `mail.port`; the server doesn't start if you set `465`.